A second-year student at a law school housing clinic has one set of case notes on an eviction matter and three people waiting for news: the tenant, the supervising professor and the judge. Each needs to hear about the same events, but a letter that suits the tenant would be useless to the court.

The `status` skill of the legal-clinic plugin, in Anthropic's GitHub repository anthropics/claude-for-legal, is built for this. From the same case notes it produces a case status summary for whichever audience the student picks. The client-facing version is in plain language, the internal version is for the professor, and the court-ready version uses formal caption format per local rules. The facts stay identical across all three, while the framing and the depth differ. Every version is a draft for student analysis and attorney review.